An administrator who wants each newly created workspace to keep its Sealed Safety Data in the organization's own cloud bucket can turn that preference into a requirement. Enterprise Frontier Safeguards, which is in beta, calls this arrangement customer-owned storage. The requirement covers all new workspaces that keep Sealed Safety Data, and the mechanism for setting it is a policy for new workspaces.